Claude via AWS AI Factories leaves the infrastructure work to AWS, which deploys and operates the AI infrastructure in the customer's data center. The customer and AWS jointly agree on the nationality and security clearance of the operators. Once the AI Factory is live, it connects to the AWS services, tools, and data pipelines that the customer already uses.